**Labels for a control-room screen**

A transit agency's agent reviews rider complaints route by route, and a wall display should say what job just began. The developer has been hard-coding titles and stage lists.

Claude Managed Agents (beta) supplies them. The job is a workflow run, the execution of a program that the agent wrote to run many agents, and its `workflow_run.created` event includes fields such as these:

```json
{
  "type": "workflow_run.created",
  "workflow_run_id": "wrun_01J8XkN5uT3vHpLqRfWdY2",
  "name": "Review rider complaints",
  "description": null,
  "phases": [
    { "id": "wrph_01Kd3a1f3", "name": "Read complaints", "description": null }
  ]
}
```

`phases` lists the named stages that the workflow declares. It is always present but can be empty, and each entry has `id`, `name` and `description`. Any `description` is `null` when the workflow gives none. Names and descriptions are text the model wrote, so the display can show words from your request. The run's `name` can instead be one that the server assigned.